`gcloud auth application-default print-access-token` supplies the credential for creating a telemetry destination on Google Cloud (Anthropic managed). Its output, a Google access token, is inserted into the `Authorization` header as a Bearer token, taking the place of an Anthropic API key. A telemetry destination is the OpenTelemetry collector endpoint that an organization registers to receive spans from its Claude workspaces.

```bash
-H "Authorization: Bearer $(gcloud auth application-default print-access-token)"
```